The account-research skill of the Common Room plugin, in Anthropic's knowledge-work-plugins repository, tells Claude not to fill its Account Overview briefing template when data is sparse or missing. Claude instead shows only what was returned and lists what is missing, or writes "Not in your workspace". Fields from Prospector, Common Room's data on companies outside the workspace, go under their own label, and web findings go under theirs.